**Reaching a session without looking up its ID**

Fatima, a platform engineer, keeps a sticky note of session IDs beside her keyboard. She remembers that one Claude Code job has "flaky" in its name, but each time she wants to open it from the shell she hunts for the identifier first.

Her jobs are background sessions, full Claude Code conversations that keep running without a terminal attached and that appear in agent view (research preview). Claude Code v2.1.290 let two shell commands, `claude attach` and `claude logs`, take part of a session's name in place of the session ID. Attaching enters the session's full conversation.

On v2.1.290 or later, she can type the fragment she remembers:

```bash
claude attach flaky
claude logs flaky
```

The ID still works with both commands. On a version before v2.1.290, Fatima needs it.